**Working groups and interest groups for official MCP extensions**

A working group or interest group associated with an official Model Context Protocol (MCP) extension guides its development and gathers community input. SEP-2133 (created 2025-01-21) said official extensions SHOULD have such a group, so the association is stated at the SHOULD level rather than as a MUST. The proposal has Final status and is preserved as a historical record of the accepted design; the current MCP specification and its changelog are authoritative.